`client.Beta.Organization.TelemetryDestinations.Get` and its companion `List` read telemetry destinations in the Anthropic Go SDK, and both are beta. `Get` takes a `destinationID`, calls GET /v1/organizations/telemetry_destinations/{destination_id} and returns `*anthropic.BetaTelemetryDestination`. `List` calls GET /v1/organizations/telemetry_destinations and returns `*pagination.PageCursor[anthropic.BetaTelemetryDestination]`. For an SDK `client` and a `context.Context` named `ctx`:

```go
var query anthropic.BetaOrganizationTelemetryDestinationGetParams
destination, err := client.Beta.Organization.TelemetryDestinations.Get(ctx, destinationID, query)

var params anthropic.BetaOrganizationTelemetryDestinationListParams
page, err := client.Beta.Organization.TelemetryDestinations.List(ctx, params)
```